Every night, a freight broker's build pipeline asks Claude one trivial question to confirm that the connection works. The check was written long ago against 0.x of the `anthropic` Python SDK:

```python
completion = client.completions.create(
    model="claude-2.1",
    max_tokens_to_sample=256,
    prompt=f"{HUMAN_PROMPT} Why is the sky blue?{AI_PROMPT}",
)
print(completion.completion)
```

This is a Text Completions call, and 1.x no longer has that method or the two prompt constants. The Messages API version is:

```python
message = client.messages.create(
    model="claude-opus-5-6",
    max_tokens=256,
    messages=[{"role": "user", "content": "Why is the sky blue?"}],
)
print("".join(block.text for block in message.content if block.type == "text"))
```

The question becomes a `user` message, the length limit is now `max_tokens`, and the answer is assembled from the text blocks of `message.content`. The model changes as well, because retired `claude-2.x` models return a 404 whatever the SDK version.